**`/claude-api managed-agents-secure` in Claude Code**

`managed-agents-secure` is a subcommand of the `/claude-api` skill bundled with Claude Code, included in v2.1.304 or later. It reads the settings of one Managed Agent and reports where they match the "Secure your Managed Agents deployment" guide and where they differ from it. The `ant` CLI is required. Its syntax at the Claude Code prompt is:

```text
/claude-api managed-agents-secure [<agent-id>]
```